**Q: One of my tool calls keeps failing. I'm tempted to rewrite the name, description, schema and examples all in one go. Good idea?**

Make a narrower change. To fix one tool-use failure with the Claude Messages API, find the part of the tool definition that's at fault, change only that part, and rerun your eval.

The tool definition is the JSON you send in the `tools` list, and its parts are `name`, `description`, `input_schema` and the optional `input_examples`. An eval is a fixed set of test questions with known right answers, run against Claude and scored.

Let the symptom point you to the part. A wrong tool choice calls for a description change, while a value in the wrong type or format calls for changes to the schema and examples.